**Diagnosing an analyst session that dies at once**

An immediate failure of a filing analyst session usually traces to one of two causes: networking, or the EDGAR contact identity, since anonymous requests are rejected by the SEC. Following the session's Console link and opening its first error event shows what went wrong. A related symptom is the Setup tab reporting the API credential or the EDGAR identity as absent. Both values come from the server's environment, so the fix is to add them to `.env.local` and restart `npm run dev`. These entries belong to the troubleshooting table of Anthropic's Research Desk workshop in anthropics/cwc-workshops.